`group_by[]=cost_type` on `GET /v1/organizations/analytics/user_cost_report`, the legacy per-user cost report for Claude Enterprise organizations, returns one row per cost component: tokens, web search and code execution. `group_by[]=token_type` returns one row per token type, and each of those rows has `cost_type: "tokens"`. Passing both yields the per-token-type rows together with the web-search and code-execution rows. Neither dimension counts toward `limit`.

```http
GET /v1/organizations/analytics/user_cost_report?starting_at=2026-03-01T00:00:00Z&group_by[]=cost_type&group_by[]=token_type
```